`directory_connector.id` on a Connector Request Block is the tagged ID of a connector directory listing and begins with `mcpd_`. Every organization sees the same value for the same listing. It is distinct from the `mcpsrv_` ID that an organization's enabled connector has. The field appears in the beta Connectors API of the Claude API, which is limited to Claude Enterprise organizations.